# Code Review: A Shell Script That Looks Up an RBAC Group

A teammate submitted this script to retrieve an RBAC (role-based access control) Group through the Claude API's Get RBAC Group endpoint:

```bash
RBAC_GROUP_ID=Engineering
curl https://api.anthropic.com/v1/organizations/rbac_groups/$RBAC_GROUP_ID \
    -H 'anthropic-version: 2026-10-21' \
    -H 'Authorization: Bearer $ANTHROPIC_API_KEY'
```

**Method and path: correct.** The endpoint is `GET /v1/organizations/rbac_groups/{rbac_group_id}`, and the URL matches that shape. A comment in the script should note that this is a beta organization endpoint and that it works for Claude Enterprise organizations only.

**Variable value: change needed.** `Engineering` is a group name, but the path expects the group's ID. In the endpoint's example response the ID begins with `rbac_group_`, as in `rbac_group_012rppKaSVsmTo6NqRDXQXNF`, and the object's `type` is `"rbac_group"`.

**Authentication: change needed.** Sending the API key as a bearer token in `Authorization: Bearer $ANTHROPIC_API_KEY` follows the reference example for this endpoint. The single quotes are the bug, because they stop the shell from expanding the variable, so the literal text `$ANTHROPIC_API_KEY` would be sent in place of the key. Use double quotes.

**Version header: fine as written.** `anthropic-version` is an optional string header on this endpoint, and `2026-10-21` is the value that the reference example uses.

Revised version, with the sample ID standing in for a real one:

```bash
RBAC_GROUP_ID=rbac_group_012rppKaSVsmTo6NqRDXQXNF
curl https://api.anthropic.com/v1/organizations/rbac_groups/$RBAC_GROUP_ID \
    -H 'anthropic-version: 2026-10-21' \
    -H "Authorization: Bearer $ANTHROPIC_API_KEY"
```